**Q: I'm going through Claude Code's skipped retention sweeps and see `"user_source_disabled"` and `"remote_settings_unknowable"`. Do these mean somebody has a broken local settings file?**

Neither `skip_reason` value on the `claude_code.retention_sweep` OpenTelemetry event (v2.1.227 or later) describes that.

`"user_source_disabled"` appears when user settings are excluded, for instance through the `--setting-sources` flag or the SDK's `settingSources` option, and none of the enabled sources supplies `cleanupPeriodDays`, the setting for how long transcripts and other data are kept.

`"remote_settings_unknowable"` concerns a session in Claude Desktop's Code tab on a third-party deployment. That session asked for server-managed settings and got no usable response back, which means `cleanupPeriodDays` could have a value that Claude Code can't see.